Before morning clinic, a primary care physician opens the record of a man she has treated for years for several conditions, and she has to work out where things stand. That pre-visit work is the burden Elation Health's Clinical Insights feature addresses. Primary care clinicians must review dense, longitudinal charts before each visit, stitching together notes, labs, vitals, medications and problem lists to reconstruct a patient's health story. According to Anthropic's customer story on Elation, this chart prep consumed time that could have gone to patient care, particularly for complex patients with multiple conditions managed over years. Clinical Insights works inside Elation's electronic health record (EHR), where Claude Haiku 4.5 condenses the most relevant chart information into a concise summary with citations to the underlying entries.